Outgoing invoices are sometimes created somewhere other than wflow.com: in an ERP, an e-shop, an invoicing tool or an Excel file maintained by hand. Those issued invoices can be loaded into wflow.com from any csv, xls or xlsx file, with the wflow MCP carrying the import. The skill that does this is named `issued-invoices-import` and ships in the Wflow plugin for Claude.